# Review comments on a Claude customer service agent

A developer submitted a plan for a chatbot on the Claude API that looks up customers and manages orders. The reviewer's comments point to Claude Cookbook recipes from 2024.

**On the tools.** "Your plan matches 'Creating a customer service agent with client-side tools' from April 2024. That recipe builds a chatbot with tools for exactly these two jobs, customer lookup and order management."

**On validation.** "Nothing here checks tool inputs. The April 2024 note-saving recipe builds tools from Pydantic models, which makes them validated and type-safe. For order totals, the calculator tool recipe from the same month covers arithmetic."

**On tool selection.** "The plan never mentions `tool_choice`, the parameter that controls how Claude selects tools. The May 2024 'Tool choice' recipe covers both forced and auto selection. State which one each step needs."

**On the prompt.** "The prompt section is empty. Metaprompt, from March 2024, is a prompt engineering tool for this blank-page problem: it generates a starting prompt for your task."

**On testing.** "Add a test plan. 'Generate synthetic test data for your prompt template' (August 2024) produces synthetic test cases, and 'Building evals' (March 2024) shows evaluation systems that measure Claude's performance on key metrics."

**On growth.** "If one request later needs several pieces of work, read 'Orchestrator workers' from December 2024. In that pattern a central LLM hands tasks to worker LLMs dynamically and synthesizes what they return. 'Using Haiku as a sub-agent' (March 2024) split roles in a related way on financial reports, with Haiku sub-agents extracting and Opus synthesizing."